Lena, a technical writer, has a Claude Code skill that reviews documentation drafts. She currently writes "do not use these tools" in the skill's body and would rather have Claude Code enforce it.

The skill's `disallowed-tools` frontmatter field blocks the tools she lists while the skill is active. How far the block reaches depends on whether the skill also sets `context: fork`, which runs it in a forked subagent:

- Without `context: fork`, the restriction covers calls Claude makes after she or Claude invokes the skill, for the rest of that turn.
- With `context: fork`, it covers the forked subagent's calls.

The field is tied to that one skill. If Lena wants a tool blocked across every skill and every prompt, she should add deny rules to her permission settings.